**Counting work outside projects in Claude Enterprise cost reports**

A Claude Enterprise organization can tag its claude.ai projects with a label such as a cost code, but members also work in standalone chats and in Claude Code and Cowork sessions. Chat and session tags put a label on that work. The Usage and Cost Analytics API can then report it alongside project usage, so one figure per cost code covers projects, chats and sessions together.

Reports of this kind are in beta. They are open to eligible Claude Enterprise organizations, and the beta header is `analytics-usage-cost-2026-08-24`.

The attribution rule depends on where the usage happened. When it took place inside a project, it is credited to the value that the project carries. When it took place outside any project, it is credited to the value set on the chat or session itself.

A small case shows the effect. Suppose a project has the tag `cost_code` set to `CC-4410` and has cost $200 USD. A chat that belongs to no project carries the same tag and has cost $50 USD. The two kinds of report treat these amounts differently:

| Report | Total for `CC-4410` | The chat's $50 USD |
| --- | --- | --- |
| With chat and session tags | $250 USD | Included in the total |
| By project tag | $200 USD | Listed with no value |

A report by project tag counts project tags only, which is why the chat's cost stays outside its `CC-4410` figure even though the chat is tagged.